An internal tools developer built a dashboard that edits stored service secrets, and every rejected edit shows the same unhelpful message, "400". The Claude API's beta Update Bundle Credential endpoint for Claude Tag (`POST /v1/organizations/claude_tag/bundles/{bundle_id}/credentials/{credential_id}`) gives a more specific reason in the response body, at `error.details.error_code`. She can display or branch on that value. The codes with HTTP status 400 are:

- `bundle_attachment_not_supported`
- `bundle_on_call`
- `cmek_not_ruled_out`
- `cmek_operation_unsupported`
- `credential_auth_required`
- `credential_host_not_allowed`
- `credential_host_restricted`
- `credential_limit_exceeded`
- `credential_read_only`

The endpoint can also return the general HTTP errors, so her handler keeps a fallback branch for responses outside this list. Because a refused field means that no field is stored, the dashboard can keep showing the earlier values.